Priya builds a service that drafts long technical manuals through the Claude API in TypeScript. Some responses stop at a limit before the manual is finished, so her code pastes the partial text into a new request and asks for the rest. She also wants a say in how long the server keeps working on one request.

Version 1.25.0 of the Anthropic TypeScript SDK, released on 2026-12-22, added API support for both needs under the names resumption and server timeouts. Resumption continues a response that stopped at a limit, and it is a beta feature. Priya turns it on in two steps: she sends the `resumption-2026-10-08` beta and enables `resumption`. For the second need, she uses `server_timeout_minutes`, which sets how long the server works on a request. She needs version 1.25.0 or later of the SDK for these additions.